When the Zoom Contact Center UI fails to appear in an iOS app, there are two places to look. One is the credentials, where the `entryId` or `apiKey` may be invalid. The other is startup, where the sequence of initializing the SDK and registering listeners may be missing. This diagnosis comes from step 7, "Fast Decision Tree", of the Contact Center iOS 5-Minute Preflight Runbook in the partner-built Zoom plugin in anthropics/knowledge-work-plugins.